Two drafts of a page layout can be compared by Claude in a single call, as can consecutive pages of a document. Both pictures go into one `user` message for joint analysis, each introduced by a text label so that the question and any follow-up turns can cite it by name. The Python SDK code below, using Claude Opus 5.6 and two base64-encoded JPEG strings, assembles label, image, label, image and question, then passes them as `content` to `client.messages.create(...)`:

```python
content = [
    {"type": "text", "text": "Image 1:"},
    {
        "type": "image",
        "source": {"type": "base64", "media_type": "image/jpeg", "data": draft_a},
    },
    {"type": "text", "text": "Image 2:"},
    {
        "type": "image",
        "source": {"type": "base64", "media_type": "image/jpeg", "data": draft_b},
    },
    {"type": "text", "text": "What changed between Image 1 and Image 2?"},
]

client = anthropic.Anthropic()
message = client.messages.create(
    model="claude-opus-5-6",
    max_tokens=1024,
    messages=[{"role": "user", "content": content}],
)
print(message.content)
```